A translation service hits the output cap halfway through a long manual. On the follow-up call, the developer would like a larger cap and streaming, and wonders what else is safe to adjust.

With Resumable Messages, a beta of the Claude Messages API (header `resumption-2026-10-08`), the follow-up is a resuming request: it carries appended blocks and a resumption token. Apart from those two additions, it can change only these fields:

- `max_tokens`
- `stream`
- `server_timeout_minutes`
- `service_tier`
- `thread`
- `cache_control`, apart from the top-level value on a thread continue request
- the `thinking.block_binding` setting
- the authorization tokens in `mcp_servers`

Raising `max_tokens` and switching `stream` are both allowed, so the developer's plan works. If the service also connects to a glossary through `mcp_servers`, it can replace the authorization tokens there when it resumes.